You don't need a new conversation to open a pull request or ask for more edits after Claude finishes a round of work in the cloud. Once the branch is on GitHub, the conversation where you submitted the task is also where you read the diff, add inline comments, create the PR, or send a follow-up message. Watching is optional during the work itself: you can steer Claude as it goes or leave and come back. This review flow belongs to Claude Code cloud sessions.